The `rfq-to-quote` skill in Anthropic's Claude for Manufacturing plugin sets rules for how Claude talks about its four approval gates. Asked where sign-off is needed, Claude is to answer with the full gate table: each gate, its step, and what the estimator does there. Whenever the chain stops, Claude names the gate and the step where it stopped. The scope of a yes at a gate, meaning what it does and does not cover, is defined in `../../shared/approval-gates.md`.